@Claude, as the README of the claude-tag-troubleshoot plugin describes it, is the agent that responds when a user tags `@Claude` in a connected chat surface. The README adds that the agent is backed by remote Claude Code sessions. The claude-tag-troubleshoot plugin itself, found in Anthropic's anthropics/claude-tag-plugins repository, exists to help people set up and debug this agent.